# Reference Mapping with scANVI

Reference mapping, also called label transfer, is a way of assigning cell types to a new dataset. It involves two datasets. The reference is an atlas whose cells already carry cell type annotations. The query is new data whose cells have no annotations yet. A model pre-trained on the annotated reference is applied to the query and predicts a cell type for each of its cells.

Anthropic's knowledge-work-plugins repository on GitHub documents this technique in its bio-research plugin. The plugin's scvi-tools skill includes a reference file, `label_transfer.md`, on carrying cell type annotations from a reference atlas over to query data with the scANVI model. That file describes reference mapping as faster than re-clustering and more consistent across studies.

## Why scANVI

The skill's guidance gives three reasons that scANVI excels at the job. It embeds reference and query cells jointly, in one shared space. It transfers labels probabilistically. It also handles batch effects between the reference and the query.

## Where the method fits

Four situations or motives are named for choosing reference mapping. The first is annotating a new dataset when an atlas already exists. The second is keeping annotation consistent across multiple studies. The third is speed, since the query does not have to be re-clustered and annotated by hand. The fourth is quality, because the predictions draw on reference annotations that experts have curated.